An IT administrator at a design agency raised one illustrator's monthly Claude spending cap last week, and now the team lead wants it raised again. She wonders whether she must delete the old cap first or risk creating a duplicate.

No deletion is needed. In the Claude Enterprise Admin API (public beta, for Enterprise organizations with usage credits enabled), `POST /v1/organizations/spend_limits` sets a per-user override, meaning a limit written for one member in place of the inherited one. The call is an upsert: when the member already has an override, the new value overwrites it in place.

```bash
curl -X POST "https://api.anthropic.com/v1/organizations/spend_limits" \
  -H "x-api-key: $ANTHROPIC_ADMIN_KEY" \
  -H "content-type: application/json" \
  -d '{"scope": {"type": "user", "user_id": "user_01AbCdEfGh"}, "amount": "90000"}'
```

The key must carry the `write:spend_limits` scope. The response is the SpendLimit object that was written, so she can confirm the new `amount`, given in minor units.